Your identity provider comes before Claude when a Claude Enterprise member reports a lost or stolen device. Sign the person out there, or disable their account there, and only afterward sign them out of Claude with the beta Admin API sign-out request or the **Sign out everywhere** action. Skipping that step lets whoever holds the device sign in again, using the device's identity provider session or the person's mailbox.